**Q: Which product names work when splitting plugin usage by surface? I expected every Claude product to be there.**

Only three do. On the Claude API's `GET /v1/organizations/analytics/plugins`, the `product` dimension takes `chat_cowork_unified`, `claude_code` or `cowork`, because those are the only surfaces with plugin attribution. That holds for both `group_by[]=product` and `filter[]`, as in this request:

```
GET /v1/organizations/analytics/plugins?date=2026-03-02&filter[]=product:cowork
```

`chat_cowork_unified` stands for Chat and Cowork unified, meaning Cowork's features inside claude.ai chat. As a `filter[]` value, it is accepted only where Chat and Cowork unified is available.